Bucket region, as a setting of customer-owned storage in Enterprise Frontier Safeguards (EFS, in beta), governs a single thing: the location where your cloud provider keeps the objects in that bucket. Customer-owned storage holds a Claude workspace's Sealed Safety Data in a bucket in your own cloud account. Setting its region to `ap-northeast-1`, for instance, leaves the location of Claude model inference unchanged, and it also leaves unchanged where Anthropic processes your data.